**Letting a background agent see how much it has left**

Consider a Claude agent that works through a job with nobody watching, making request after request. The developer wants it to know how many tokens remain for the entire job, not for a single reply, so that it can pace itself. Claude Platform provides this as a task budget: one allowance shared across the loop, shown to the model as a countdown. It constrains wall-clock time only as a side effect, so when a user is waiting, a limit in seconds matches the problem better.